Two engineers disagree in a pull request for a wildlife-survey reporting agent. One copied the stop-handling steps from the page of a Claude Platform feature that the agent uses. The other points out that the agent's requests now ask for a way to continue interrupted turns, and that the two sets of instructions differ.

The second engineer has the deciding point. The agent's requests enable Resumable Messages (beta, header `resumption-2026-10-08`), in which a resumption token continues a stopped turn. For a request that enables it, the Resumable Messages rules replace the steps that another feature's page gives for the same stop. They cover matters such as which fields a resuming request can change and how long a token lasts.

The override depends on the request, so the handler should apply the Resumable Messages rules to the requests that have the feature enabled.